**Choosing one workspace when a federation rule covers several**

With workload identity federation, a single federation rule can span multiple workspaces, while the token that gets minted may need to apply to just one of them. Claude Code addressed this on May 13, 2026, in version 2.1.141, with an environment variable that limited the token to a particular workspace: `ANTHROPIC_WORKSPACE_ID`.